# Three wrong assumptions carried over from ordinary tools

Developers who have written their own Messages API tools tend to bring certain expectations to the advisor tool (type `advisor_20260301`, beta header `advisor-tool-2026-03-01`), which lets an executor model ask a higher-intelligence advisor model for a plan or a course correction. Three of them need adjusting.

**"The executor writes its question into the tool input."** No advisor call carries arguments. The block that the executor emits looks like this every time, apart from the `id`:

```json
{"type": "server_tool_use", "id": "srvtoolu_abc123", "name": "advisor", "input": {}}
```

Nothing travels to the advisor through `input`. The server constructs the advisor's view out of the transcript, which includes the system prompt, the tool definitions, earlier turns and tool results, and the executor's text so far. A plan that exists only in the executor's thinking blocks might not reach the advisor.

**"Each HTTP request gets a fresh `max_uses` allowance."** The limit on advisor calls belongs to the turn, and one turn may consist of several requests. Resuming after `pause_turn` continues the turn, and so does a request whose final message is made up solely of `tool_result` blocks. Calls spent earlier in the turn still count. Resuming with a resumption token, part of the Resumable Messages beta, is the exception: there the limit applies to each request, so the turn as a whole may go past `max_uses`.

**"A built-in tool takes only its own parameters."** Besides `type`, `name`, `model`, `max_uses`, `max_tokens` and `caching`, the advisor definition accepts the properties common to all tool definitions: `strict`, `defer_loading`, `allowed_callers` and `cache_control`.